A conservative scenario in a discounted cash flow (DCF) valuation can be built from five settings: revenue growth drawn from the bottom of the company's historical range, margin compression or no expansion, a raised risk premium that lifts the weighted average cost of capital (WACC), a reduced terminal growth rate, and heavier capital expenditure (CapEx) assumptions. That combination is the Bear case in the three-case framework of the `dcf-model` skill, published in the model-builder plugin of Anthropic's financial-services GitHub repository.